**Is it possible to mix permission policies inside one Claude Managed Agents toolset, or is it one policy for all built-in tools?**

Mixing works. Put the general policy in `default_config` and override it per tool in `configs`. This `agent_toolset_20260401` entry uses `auto` broadly, requires approval for `bash`, and disables the web tools:

```json
{
  "type": "agent_toolset_20260401",
  "default_config": {
    "enabled": true,
    "permission_policy": { "type": "auto" }
  },
  "configs": [
    { "name": "bash", "permission_policy": { "type": "always_ask" } },
    { "name": "web_fetch", "enabled": false },
    { "name": "web_search", "enabled": false }
  ]
}
```

Calls to `read`, `write`, `edit`, `glob` and `grep` are each evaluated by the server, which runs, denies or pauses them. A `bash` call waits until your client sends a `user.tool_confirmation` event. `web_fetch` and `web_search` stay off.